**My OpenTelemetry exporter shows no turn spans, model calls or bash runs for a Claude Managed Agents session. Is my setup broken?**

Probably not. A Claude Managed Agents session runs its agent loop on Anthropic's infrastructure, inside an environment, which is the container where the agent's tools execute. Your process never performs those steps, so the SDK has nothing to record for them. Turn spans, model-request spans and prebuilt-toolset tool spans such as bash are API spans, emitted on Anthropic's side.

To receive them, register a destination in the Console, meaning your backend's OTLP HTTPS endpoint and auth header. API spans are available on the Claude API only. Claude's OpenTelemetry tracing is in beta, so span names and attributes can change between versions.